# Review Comments: A Draft Plan for Using Claude's Microsoft 365 Connector

A sales team drafted five assumptions about using Claude with work or school Microsoft accounts. The reviewer's comments follow each one.

> "Claude will find last quarter's client emails and related Teams discussions."

Accepted, with one condition. Claude can search Outlook threads and access message content and metadata, filtered by date, sender, subject, and other criteria. In Teams, it accesses chat messages and channel discussions where the user is a participant. It can also review Outlook Calendar meeting summaries, attendee information, and content.

> "We'll restrict the connector to the Sales SharePoint site."

Rejected. Sites.Selected is not supported, so no allowlist of specific sites can be applied. The search covers all SharePoint content that the user already has permission to access.

> "Claude will schedule follow-ups and update the tracker file."

Accepted once an admin enables write tools, the tools that let Claude take actions. Claude can then create, update, and delete calendar events, send invitations, and create and update OneDrive and SharePoint files. The same tools cover drafting, sending, and organizing email, and sending Teams messages. Plan for per-user limits.

> "Claude will email the proposal PDF to each client."

Rejected. Write tools don't currently support attachments, so Claude can't send, forward, or draft an email that has one.

> "Everything Claude writes will be marked as coming from an agent."

Correct this line. Sent emails include a message header that identifies them as agent-initiated. Teams messages, file writes, and calendar writes aren't currently tagged.